**Pointing Claude Code at a new place to install plugins from**

A plugin marketplace may live in a GitHub repository, behind a git URL, in a hosted `marketplace.json` file, or at a path on your own disk. One shell command covers all four cases in Claude Code: `claude plugin marketplace add <source> [options]`. It writes a declaration of the marketplace into a settings file. Claude Code looks at how the `<source>` argument is written, and from that form it picks both the source type and the fetch method. For example, the `owner/repo` form below is cloned from GitHub.

```bash
claude plugin marketplace add your-org/your-marketplace
```